"I only attached our repo so the job could read the code. Why did its conversations never reach the archive?" The question comes from an engineer working on a restaurant reservation app, and the archive is fed by the Compliance API's remote session list, an endpoint for Claude Enterprise organizations.

The repository explains it. Adding a repository, a GitHub event trigger, or an API trigger in the scheduled task form is one way that a user creates a Claude Code cloud scheduled task. The remote session list returns cloud runs of Cowork scheduled tasks, but it does not return most runs of the Claude Code kind. A run that belongs to a project in the new projects experience can be returned.

When a recurring job is missing from the archive, ask its owner whether any of those three options was added in the form.